`strict: true` changes what a booking tool receives from the Claude API. Take a booking system whose tool needs `passengers: int`. If the tool is not strict, a model such as `claude-opus-5-6` might supply the word, `passengers: "two"`, or the digit as a string, `passengers: "2"`. With strict tool use turned on for that tool, the response contains `passengers: 2`. Type-safe parameters like this are guaranteed when the stop reason is `tool_use`.